Giving someone a view of workspace billing information on Claude Platform can't be done by assigning Workspace Billing directly. The person needs the organization billing role, which passes Workspace Billing access to every workspace. Organization admins likewise get Workspace Admin access everywhere without being added, whereas organization users and developers need an explicit addition for each workspace. This mapping from organization roles to workspace access is role inheritance.